### What occupies the right side of the status row

The right-hand part of the row holding a custom Claude Code status line is not reserved for the script's text. Outside fullscreen rendering, Claude Code places its own messages there, and some of them rotate through only briefly. The short-lived ones are transient notifications, including the context-low warning. The others are system notifications, for instance those about auto-updates. Fullscreen rendering is the exception, since it moves notifications to a separate row.